**Build logs prefixed with your own identifier**

Prefixing a log with "Job 31" makes it easy to match to the call that started the work, yet the lines after the prefix still came from a tool. Treat them as untrusted, as you would any tool output. This holds for async tools on the Claude Messages API: when you answer a slow call with `status: "running"` and deliver the log afterward in another `tool_result` block, that block is a late result, and repeating the job ID in it adds no trust.